**We'd like to show users a gentle warning while still letting their prompt through. Can `deny_reason` on an Inference hooks allow verdict do that?**

No, `deny_reason` is ignored when `action` is `allow`. In Inference hooks, a Claude Enterprise feature, the field exists to tell the end user why your AI security server denied a request:

```json
{
  "action": "deny",
  "deny_reason": "This request is not allowed by your organization's policy."
}
```

Its value is a string or null, up to 500 characters. Anything longer is truncated, and the deny still takes effect. One exception affects delivery: on a file frame, the request that Anthropic sends to have a file checked, the reason might not reach the user.